# Exam question with model answer: enrollment links on three deployments

**Question.** A company serves end customers through the Claude API, Claude Platform on AWS, and a Microsoft Foundry deployment hosted on Anthropic. Explain how it creates a Verification Portal enrollment link, the URL that lets an end customer link their user profile to their own Anthropic organization, in each case.

**Model answer.**

*Claude API.* Send `POST /v1/user_profiles/{id}/action_urls` with the profile ID in the path and `action.type` equal to `enroll_end_user` in the body. The Python SDK method sits outside the beta namespace, and the link is in `.url`:

```python
client = anthropic.Anthropic()

action_url = client.user_profiles.action_urls.create(
    "uprof_011CZkZCu8hGbp5mYRQgUmz9",
    action={"type": "enroll_end_user"},
)

print(action_url.url)
```

*Claude Platform on AWS.* The endpoint is `POST /v1/user_profiles/{id}/enrollment_url`. It takes no body and is sent with the header `anthropic-beta: user-profiles-2026-08-18`. As with the standard call, the response includes `url` and `expires_at`. SDKs and the CLI place this call in the beta namespace:

- Python: `client.beta.user_profiles.create_enrollment_url()`
- TypeScript: `client.beta.userProfiles.createEnrollmentURL()`
- C#: `client.Beta.UserProfiles.CreateEnrollmentUrl()`
- Go: `client.Beta.UserProfiles.NewEnrollmentURL()`
- Java: `client.beta().userProfiles().createEnrollmentUrl()`
- PHP: `$client->beta->userProfiles->createEnrollmentURL()`
- Rust: `client.beta().user_profiles().create_enrollment_url()`
- CLI: `ant beta:user-profiles create-enrollment-url`

*Microsoft Foundry, hosted on Anthropic.* The `action_urls` endpoint isn't available on Microsoft Foundry. The company creates the link from the Claude API organization in which the user profile was created.

**Marking notes.** Deduct points for an answer that puts the standard Python call under `client.beta`, attaches an `action` body to the AWS request, omits the AWS beta header, or sends the `action_urls` request to Microsoft Foundry.